`tools`, the array of tool definitions in a Claude Messages API request, is sent again in the follow-up request after Claude calls a tool. `model` and `max_tokens` are repeated too. The second request restates everything from the first and then adds the new messages. In the `get_weather` example, these fields are identical in both requests:

```json
"model": "claude-opus-5-6",
"max_tokens": 4096,
"tools": [
  {
    "name": "get_weather",
    "description": "Get the weather forecast for a city.",
    "input_schema": {
      "type": "object",
      "properties": { "city": { "type": "string" } },
      "required": ["city"]
    }
  }
]
```